**Counting who has at least opened the app**

After rolling out Claude Desktop across a state agency, Fatima wants a headcount that includes staff who launched the app but haven't asked Claude anything yet. Her workaround so far has been an email survey that few people answer.

The **Members with usage** tile covers this. It is on the **Breakdown** tab (beta) of the **Analytics** page in the Claude government organization admin portal, and it counts members with any usage, including members who only opened Claude Desktop.

Fatima goes to **Usage > Analytics**, selects **Breakdown**, sets **First day** and **Last day** around the rollout (up to 31 days), clicks **Apply**, and reads the tile. It counts up to 10,000 members, a ceiling that matters in a very large organization. The **Active users** section wouldn't serve her, because it requires that Claude answered the person at least once.